**Which claims make a Claude sign-in ID token invalid? Building a test matrix.**

Write a rejection test for each of these four, in addition to a bad signature. An ID token from Sign in with Claude (in beta) is acceptable only when all of them hold:

* `iss` equals `https://identity.anthropic.com/users`.
* `aud` equals your app's client ID.
* `exp` is in the future.
* `nonce` equals the random value that your back end stored with the browser session before redirecting the user to `auth.claude.com`.

Pay the most attention to the `iss`, `aud` and `nonce` tests. Most JWT libraries handle the signature and `exp`, yet many verify `iss` and `aud` only when you supply the expected values, so supply them. The `nonce` comparison belongs in your own code.